Every category owner can enter a vendor renewal with the same preparation when the team's standards live in one shared Claude Cowork skill. Those standards include fallback positions, the redline format, and the terms Legal will or won't accept. After working through a renewal, tell Cowork either to turn the work done in that task into a new skill or to revise an existing plugin skill using your feedback. For vendor renewals, the skill to edit and then share is `/vendor-review` from the Operations plugin.